Rank every eligible setup for a Claude API workload by speed on the wait the user cares about, and take the top entry. Now strike out each setup that costs more per task than the current one, and take the top entry again. Those two picks are the "two results" of a measured latency search, which weighs model, effort, thinking and other changes on an eval. A single configuration can win both rankings, which always happens if the cost limit per task is at or under today's cost.